**After a human rules on an escalated case, who records it?**

*In the MongoDB Atlas fraud-review cookbook for Claude Managed Agents, I'd like to tell later whether a person or the agent decided, and what the agent had suggested. Is that kept?*

Both are kept. After calling `escalate`, the tool that pauses for a reviewer, the agent receives the human's decision. Its system prompt then directs it to call `record_decision` with that decision, with `escalated=true`, and with `recommended_decision` set to what it had recommended earlier.

The agent doesn't supply the reviewer label. The Python handler running in your application derives it from the tool input `inp`:

```python
reviewed_by="human" if inp.get("escalated") else "agent",
```

An escalated case is therefore stored as reviewed by "human" and any other as reviewed by "agent". For escalations, the audit event holds both the human decision and the recommendation.